Auto mode in Claude Code relies on a permission classifier to review actions, and in some setups that review runs server-side. Claude Code 2.1.281 widened what the server-side review covers: read-only shell commands and sandboxed shell commands now also wait for it. When the review flags one of those commands, the command is blocked. The change applies only where the classifier review runs on the server side.